# How to set up linked billing and test it

Linked billing (beta) lets your customers link their Claude Console organization to your app so that Anthropic bills them directly for the Claude requests you run for them.

## Create the app

1. In the Claude Console, create an OAuth app.
2. Under **What the app can do**, select "Bill and link to organizations."
3. Accept the Linked Billing Terms when the prompt appears.
4. Open the **Client authentication** tab and set up client authentication, an operator service account, and a default workspace.
5. Put a button in your product that starts linking, for example "Link your Claude organization," using Anthropic's branding samples.
6. Create one user profile for each customer organization that will pay.

## Choose the payer on each request

A request that the customer should pay for carries three things: the customer's profile ID, the billing beta header, and `billing_policy` with `bill_to` set to `user_profile`. Leave `billing_policy` off when you want to pay for the usage yourself.

## Test before launch

Every new app begins in testing. During that stage, only the test users you list can link it. You may list up to 10, and each of them must set a monthly limit of $50 or less.

The Claude Console organization that owns the app can't be linked to it. To see the flow the way a customer would, you need a second Console organization that is eligible to link.

## Publish

Publish the app once you are ready for customers. Unless your organization has invoiced billing, you verify the app's domain and Anthropic reviews the app before it is live.